Lucia writes poetry and is preparing a complaint about a Claude user who she believes is reproducing her collection. She would rather the other person never learn who complained, and she assumes the report stays between her and Anthropic.

She should know what Anthropic shares before she files. If Anthropic acts on a copyright report, it notifies the affected Claude user, where it can identify that user, and gives them the reasons for its action. Anthropic may also tell the affected user the name of the rightsholder and the work identified in the report. In Lucia's case, the rightsholder is Lucia herself, so the user could be told her name and the collection she identified. These disclosures are tied to Anthropic acting on the report, and naming the rightsholder and work is something Anthropic may do, not something it always does.